Marcus, a solo founder, has confirmed with `curl` that his dice server returns its HTML. Now he wants to watch the dice appear in a real Claude chat and later share the server with two friends.

His display is an MCP App, interactive UI that an MCP server renders inside a Claude conversation. Claude connects to a server added by URL from Anthropic's infrastructure over the internet, so `localhost` won't work. The route is:

1. Give the MCP server a public HTTPS URL, or expose it through a tunnel while iterating.
2. Add it by URL as a custom connector.
3. Turn the connector on in a chat.
4. Ask Claude to roll dice.

Before hosting the quickstart server for his friends, Marcus must add authentication, because as written it lets anyone who can reach it call its tools.